**Q: I'd like to run the Code Modernization plugin for Claude Code one command at a time. I assume that means copying our huge repository into the work folder first?**

No copy is needed. The `--source` flag makes a link at `legacy/<name>` and copies nothing, so a huge repository stays where it is. To go step by step, use these commands:

```
/code-modernization:modernize-preflight <name> --source <path to your code>
/code-modernization:modernize-status <name>
```

Start with preflight, then follow the "next step" line that each command ends with. `<name>` is a short label of your choice, made of letters, digits, `-` and `_`. The status command can be run at any time. It says where the work stands and gives the exact command to paste next.